**Code review: an MCP server that proxies an internal wiki**

The server under review implements the resources feature of the Model Context Protocol (MCP), version 2026-07-28. It downloads wiki pages over the internet and hands them to clients, which cannot load those pages themselves. It currently describes a page like this:

```json
{
  "uri": "https://wiki.example.com/onboarding",
  "name": "onboarding",
  "mimeType": "text/markdown"
}
```

**Comment 1: replace the scheme.** An `https://` URI stands for a resource available on the web, and a server SHOULD use it only when the client can fetch and load that resource directly, with no need to read it via the MCP server. Clients here depend on the server. In that situation the server SHOULD prefer another scheme or define a custom one, even though its own download happens over the internet. A suggested revision:

```json
{
  "uri": "wiki://pages/onboarding",
  "name": "onboarding",
  "mimeType": "text/markdown"
}
```

`wiki://` is a name made up for this project. Any custom scheme MUST accord with RFC 3986 and be designed with the guidance on the standard schemes in mind.

**Comment 2: stop answering unknown pages with an empty array.** For a page that does not exist, the `resources/read` handler puts this in its result:

```json
{ "contents": [] }
```

That is prohibited (MUST NOT), since the client could read it either as "blank page" or as "no such page". Return a JSON-RPC error with code `-32602` (Invalid Params).

**Comment 3: keep internal failures distinct.** When the handler itself fails unexpectedly, it should not claim that the page is missing. Servers SHOULD report internal errors with `-32603`.